**`CLAUDE_CODE_ENABLE_TELEMETRY` in the console's Claude Code JSON**

`CLAUDE_CODE_ENABLE_TELEMETRY` and the `OTEL_LOG_` variables apply from the `env` block of the JSON on the Enterprise Admin Console's **Claude Code** page only when the value is `0` or `false`. From that location they can turn OpenTelemetry, or some of its logging, off. They can't turn the export on. To make Claude Code export OpenTelemetry data, an administrator fills in **OTLP endpoint** on the console's **Telemetry & updates** page.